**Will the Claude API pop up a login or redirect for OAuth when it first contacts my MCP server?**

Don't plan on that. With the MCP connector (beta), you complete the OAuth flow yourself before calling the Messages API, then hand over the resulting access token. It goes in the `authorization_token` parameter of that server's definition:

```json
{
  "mcp_servers": [
    {
      "type": "url",
      "url": "https://example-server.modelcontextprotocol.io/sse",
      "name": "authenticated-server",
      "authorization_token": "YOUR_ACCESS_TOKEN_HERE"
    }
  ]
}
```

The order is: run OAuth, obtain the token, send the request. Refreshing is also your job, so refresh the token as needed and pass the current value. For a test token, the MCP inspector (`npx @modelcontextprotocol/inspector`) can guide you through the flow.